**From a plain-language question to a live dashboard**

To get a dashboard that updates as company data changes, a user can connect a data platform to Claude and type a question in ordinary language. Platforms Anthropic names as examples are Snowflake, Databricks, ClickHouse, BigQuery, and Amazon Redshift. Other connectors work as well, so a request for a dashboard of Salesforce opportunities is possible. Claude retrieves the answers, assembles the dashboard, and keeps it up to date. This feature, in beta as of October 8, 2026, is Claude Dashboards.